Containment entries written by the `ncr-writeup` skill in Anthropic's Claude for Manufacturing plugin follow two rules. Each entry cites where its quantity came from, such as a row on the `inventory` tab, a shipment record or a row in `production_output`. Each entry also carries `owner`, a required field whose value is null. Containment actions are assigned by a person who knows who is on shift, and the skill does not guess at names.